Months after launch, a market researcher notices that her AI agent still draws on snippets it pulled from outside pages long ago. Nobody verified them, and nothing ever removes them. If one was planted by an attacker, it is still active.

Anthropic's Zero Trust for AI Agents guide recommends context retention policies, which limit how long sensitive context persists. The method is to apply time-to-live values, meaning a set lifespan for stored items, and to expire unverified memory automatically. This prevents poisoned content from remaining active indefinitely.

Not all memory needs the same lifespan. The guide advises shorter retention periods for high-risk context such as external inputs or unverified tool outputs, and says this reduces exposure without disrupting core operational data. The researcher's snippets are external inputs, so they belong in the shorter-lived group.